**If I send a Claude Code session to the background with `/bg`, do I lose the MCP servers and flags I launched it with?**

Claude Code 2.1.143 (May 15, 2026) made `/bg` preserve `--mcp-config`, `--settings`, `--add-dir`, `--plugin-dir` and `--strict-mcp-config`, so backgrounded sessions kept their MCP servers and settings across respawn.

The same release made both `/bg` and `←`-detach (detaching with the left arrow) carry over `--fallback-model`. On overload, a backgrounded worker then degraded to the fallback model instead of hard-failing.

Directories added mid-session with the `/add-dir` slash command came a release later: version 2.1.144 (May 19, 2026) made `/bg` and `←`-detach preserve those as well.